Log lines from a parking-app backend carry a hand-typed label, `workspace=staging`, copied between services so often that nobody trusts it. Some services authenticate to the Claude API with API keys and others with access tokens.

The response itself can supply the label. On August 11, 2026, the Claude API added the `anthropic-workspace-id` response header. It carries the ID of the workspace that the request's API key or access token resolved to, and the ID begins with `wrkspc_`:

```
anthropic-workspace-id: wrkspc_...
```

The header also covers the organization's default workspace, so a credential that resolves there is identified in the same way. The developer removes the hand-typed label and logs this header's value for every Claude API response, whichever kind of credential the service uses.